**Q: We already have an API gateway in front of our LLM traffic and we're happy with it. A colleague says Claude Code now requires Anthropic's Claude apps gateway. True?**

Your colleague is mistaken. If the LLM gateway or API gateway you run today meets your needs, keep it and configure Claude Code to use it. Claude apps gateway is Anthropic's own self-hosted option, not a requirement. With your existing gateway, confirm that it supports what Claude Code expects from any gateway: the endpoints Claude Code calls and the headers and body fields it needs forwarded. Some functionality stops working when a gateway strips those headers or fields.